After a client sold a rental property, a large sum has been sitting uninvested, set aside for a house purchase. The advisor preparing the annual review wants to see what is out of range and have the idle money shown in context.

Two items in the Flags section of the drift-analysis template, used by the portfolio-rebalance-review skill in Anthropic's Claude for Financial Advisors plugin, cover this.

"Band breaches" lists each sleeve (a slice of the allocation, such as an asset class) that sits outside its band, and by how much. "Cash drag" gives cash as a percentage of the household, set against the cash sleeve of the reference, which is the standard named for the review, such as an assigned model. It also records any known reason the cash is held, so the house purchase would appear there if known. Either item reads "none" when there is nothing to report.